# How to draft a five-item benchmark in Claude and save it as a skill

These steps follow an exercise in the Claude Academy course "AI Fluency for Scientists (beta)". They produce a small test of your own work that you can rerun in any Claude chat.

**1. Request a draft.** Open a chat in which Claude already knows your work, and send:

```text
Based on what you know about my work, draft a five-item benchmark that would show whether AI is getting better at the things I care about. Make at least two items hard enough that you would probably fail them today.

For each item, write out a short made-up input in full, as text, and say what a passing answer looks like. Don't just describe the input, and don't rely on any file from me.
```

**2. Critique the draft.** Treat the items as a colleague's proposal. Point out those that don't matter, those that are too easy, and any place where the description of a passing answer is wrong. Then look at what Claude changes.

**3. Save it.** In the same chat, ask for a skill, which here is the saved benchmark that a typed phrase sets running:

```text
Save this as a skill so that when I say "run my benchmark," you answer all five items, grade each one, and give me a table of pass or fail with the reason. Put the five inputs and the passing criteria inside the skill, word for word, so that it runs without asking me anything. Then show me the skill.
```

**4. Run it.** Type "run my benchmark" in any chat. Claude answers the five items, grades them and returns the pass-or-fail table with reasons. The word-for-word instruction is what allows this run to proceed with no questions to you.